Claude Managed Agents (beta) is not eligible for zero data retention, abbreviated ZDR. One exception exists: self-hosted Managed Agents under Legacy ZDR. Agents that run in cloud sandboxes on Anthropic-managed infrastructure fall outside that exception. A Managed Agents session is a stateful resource, and its transcript persists until you delete it.